**I'm building a little reminder bot with Claude on Amazon Bedrock. I figured I'd write one function that saves the reminder and call it a day. Is that enough?**

One function leaves two gaps open. The reminder system in the Claude with Amazon Bedrock course uses three custom tools, which are functions you write for Claude to call:

1. **Get the current date time**, because Claude needs to know the current date and time and may not know the exact time.
2. **Add duration to date time**, because Claude isn't perfect with date and time addition.
3. **Set a reminder**, because Claude has no built-in way to do that.

Your planned function covers only the third. A request such as "a week from Thursday" also depends on knowing the current date and calculating forward from it correctly.